A live transcript page for a code-migration agent drops its connection mid-run. After rejoining, the Ruby backend needs to tell new events apart from those already in the session's history.

Claude Managed Agents handles this with two calls in a fixed order. Open the event stream first, so that it buffers live events. Then list past events and record their ids in a `Set`. Finally, tail the stream, skip known ids and add new ones as they arrive.

```ruby
require "set"

stream = client.beta.sessions.events.stream_events(session.id)

seen_event_ids = Set.new
client.beta.sessions.events.list(session.id).auto_paging_each { |past| seen_event_ids << past.id }

stream.each do |event|
  next if seen_event_ids.include?(event.id)
  seen_event_ids << event.id
  puts event.type
end
```

Since a stream only delivers events that occur after it opens, opening it before the listing covers events that happen while the Ruby SDK pages through history.